A crop-insurance analytics team has blocked out a week to recheck its whole history of access records once a new signing key takes over. Two checks are enough. In the Access Transparency transparency log (beta), a checkpoint is a signed statement that commits to the entire history through a Merkle tree hash. A checkpoint saved before the rotation remains a valid starting point, because the append-only proof from it to a newer one does not depend on which key signed the saved one.

So the team verifies one checkpoint signed by the new key, then verifies a consistency proof leading from its saved checkpoint to that new one. Together these cover every earlier entry as well. With `axt-verify`, an archived checkpoint file signed by a retired key is passed using `--from-trusted` rather than `--from`.